A team that has settled on `claude-sonnet-4-6` or `claude-haiku-4-5-20251001` can run it as an autonomous agent on managed infrastructure. The same holds for four Opus 4.x models, namely `claude-opus-4-5-20251101`, `claude-opus-4-6`, `claude-opus-4-7` and `claude-opus-4-8`, and for `claude-mythos-preview`. All seven IDs are on the supported-model list of Claude Managed Agents, Anthropic's agent harness, which is in beta.